A developer writing an agent for a photo studio skipped the annotation that flags `delete_album` as destructive, reasoning that the listed default was already `true`. The in-process MCP tool is marked `permission_policy: "always_ask"` in the TypeScript Agent SDK, but in `auto` mode calls pass without her `canUseTool` callback.

For `always_ask` calls, Claude Code reads an unset `destructiveHint` as `false`, although the default listed under `ToolAnnotations` is `true`. In `auto` mode that leaves the auto mode classifier able to allow the call. In `plan` mode the classifier can allow `readOnlyHint: true` tools while auto mode is available and its plan-mode review is on. In both modes `destructiveHint` has to be set to `true` explicitly, in the last argument to `tool()`:

```typescript
{ annotations: { destructiveHint: true } }
```

The policy list needs Agent SDK v0.3.301 and Claude Code v2.1.301 or later.